**When the Claude API rejects a thinking block with a 400 on Claude Fable 5.1, my handler removes that one block and retries. Is that right?**

Removing a single block can leave a gap, and the preserved-thinking check on Fable 5.1, which validates thinking against earlier history, fails blocks that follow a gap. Strip from the rejected block onward instead, so that you remove a trailing run. There is an exception: if the history holds `role: "system"` messages or two same-role messages in a row, strip every thinking block.

Your handler also has to persist that the strip happened. Later requests should send the same stripped history. If the strip lives only in the retry, the next turn replays the refused blocks.